A developer working from a Google Cloud project who wants to give a vault credential a new name and an `environment` label can send this curl command. The shell variables for project, workspace, vault and credential fill in the URL, and `gcloud` provides the Bearer token.

```bash
curl https://claude.googleapis.com/v1/projects/$ANTHROPIC_GOOGLE_CLOUD_PROJECT/locations/global/workspaces/$ANTHROPIC_GOOGLE_CLOUD_WORKSPACE_ID/invoke/v1/vaults/$VAULT_ID/credentials/$CREDENTIAL_ID \
    -H 'Content-Type: application/json' \
    -H 'anthropic-version: 2026-10-21' \
    -H 'anthropic-beta: managed-agents-2026-04-01' \
    -H "Authorization: Bearer $(gcloud auth application-default print-access-token)" \
    -d '{"display_name": "Example credential", "metadata": {"environment": "production"}}'
```

This is how the beta Update a Credential endpoint is called on Google Cloud (Anthropic managed).